**`users.list(limit=10)` sets a page size, not a total**

`client.beta.organization.users.list(limit=10)` in the Anthropic Python SDK requests organization members from the Claude Admin API ten per page. Iterating over the result with `for` fetches further pages automatically, so the loop does not end at the tenth member. Each yielded user has `id`, `email` and `role`.

```python
for user in client.beta.organization.users.list(limit=10):
    print(f"{user.id}: {user.email} ({user.role})")
```